**Q: A friend told me that if I already pay for Claude, I won't have to buy separate AI credits to build apps with Floot. Did she get that right?**

She did, according to Floot's listing in the Claude marketplace. Floot says Claude does the building with your existing Claude subscription, and for that reason you don't buy any AI credits from Floot. The exact wording is: "Claude does the building with your existing Claude subscription, so you don't buy any AI credits from Floot." Note the scope of that statement. It is about AI credits for the building work, which is the part where you describe an app and Claude writes its code in a Floot project.